A developer who has already picked a Claude model and wants to run a large job asynchronously does not need to switch models to do so. Whichever model the Messages API requests name, they can be submitted together for later processing, because batch support covers the whole model lineup. The feature providing this is batch processing through the Message Batches API, served at `/v1/messages/batches`, which cuts costs by 50 percent compared with standard API prices.